People with analytics access can already view and download enrollment records on Claude Academy's Org reports page. For an eligible Claude Enterprise organization that wants its own software to read that information, nearly the same records, though not described as identical, are available from a read-only endpoint in Anthropic's Admin API:

```
GET /v1/organizations/academy/enrollments
```